# How to Recover One Conversation After a Prefix Check Rejection (Python)

Claude Opus 5.6 stores a fingerprint of each thinking block's prefix (`system`, `tools`, and every earlier message) in the block's `signature`, as all models with preserved thinking do. When the prefix no longer matches, the prefix check fails. The API reference names it the conversation check.

1. **Choose one result.** Send `"error"` in `prefix_mismatch_behavior` on every request, so each failure arrives as a 400 error. Opus 5.6 returns that error by default, as do Claude Fable 5.2, Mythos 5.2, Mythos 5.1, and Sonnet 5.6, but the explicit value keeps the result uniform across models. Code that omits the setting must also watch for failing thinking that reached Claude with no error, unless it's append-only and causes no failures.
2. **Recognize the error.** Its text says a block `is bound to a different conversation`.
3. **Flag that conversation** and send `"drop_block"` on its later requests:

```python
import anthropic

client = anthropic.Anthropic()

def send(system, tools, messages, recovering):
    behavior = "drop_block" if recovering else "error"
    return client.beta.messages.create(
        model="claude-opus-5-6",
        max_tokens=16000,
        thinking={
            "type": "adaptive",
            "block_binding": {"prefix_mismatch_behavior": behavior},
        },
        system=system,
        tools=tools,
        messages=messages,
        betas=["thinking-binding-controls-2026-08-01"],
    )
```

4. **Keep the flag narrow.** Dropping thinking has a cost, so don't default every conversation to `"drop_block"` to make errors disappear.

The setting is in beta and acts only on the request that carries it. Sending it with thinking `"disabled"` or `"between_tools"` is a 400 error on every model. In the Java and PHP SDKs the field is `prefixMismatchBehavior`, and in C# and Go it's `PrefixMismatchBehavior`.